**Building page reads for the browser use tool**

The browser use tool (`browser_toolset_20260801`) leaves it to the developer's executor, the code that runs Claude's tool calls, to produce page reads. Those reads should be built from what the page renders, meaning the accessibility tree or the visible text. Raw DOM source should not be the basis. The purpose is security: working from rendered content keeps hidden text from reaching Claude, which matters because pages can include text written to manipulate it.